Saying that a rival is "ahead of" or "behind" the drug under study could be misread as a verdict on efficacy or safety, but in this kind of competitive map the phrases refer to development timing alone. Efficacy and safety numbers never stand bare either: each comes with the trial it is from, the population, the line of therapy and the comparator. Both requirements belong to the synthesis phase of the asset-comps workflow in the `anthropics/life-sciences` GitHub repository.